**Our internal gateway to the Claude API only lets through fields on an allowlist. A developer says they can't use `"drop_block"`. What are we missing?**

Two entries probably need adding. Allow the request field `thinking.block_binding`, and allow the `thinking-binding-controls-2026-08-01` beta in the `anthropic-beta` header. Without them, users of a gateway that accepts only known fields can't choose `"drop_block"`.

Your developer likely wants it because of preserved thinking. On Claude models with that feature, thinking fails the prefix check when the content before it has changed, for example after their own code summarizes older turns. Sending `"drop_block"` is one of two remedies there, and removing the thinking is the other. Add both allowlist entries together, because forwarding the setting with the beta header removed gets a 400 error.